The tab members of the Claude API's browser use tool each produce fixed text, which the API writes when your application returns a `browser_state` tab report. `switch_tab` yields `Switched to tab {tab_id}` and `close_tab` yields `Closed tab {tab_id}`, both taken from the call's `input.tab_id`. `new_tab` yields `Created new tab with tab_id: {tab_id}, URL: {url}. It is now the current tab.`, filled from the entry marked `active: true`. `list_tabs` yields `Available tabs:` and one line per tab, with `(current)` on the active tab only, or `No tabs available` when `tabs` is empty.